**Can I throw out our usual latency report template now that we're comparing dozens of Claude API speed changes on an eval?**

Keep it. A measured latency search, where many changes to a Claude API workload are weighed against each other on an eval, reports in the same skeleton as the standard latency-optimization report. Two sections go on top of that skeleton.

The first is "the rules written beforehand", which also carries the approved budget and the amount spent. The second is "combinations by configurations". A configuration is one setting of model, effort and thinking together, and a combination is a set of other changes switched on together. That second section covers what the first pass dropped, on what number, and what was left out.